**Why a streamed field appeared in one piece**

When a field in Claude's streamed JSON shows up complete, with no gradual build-up, check its type and the platform. Running on Amazon Bedrock or on Claude Models on Google Cloud (Google managed) is enough to explain it for any long string. Lists of numbers or strings can also land whole, as can strings constrained by `pattern`, `format`, `const`, or `enum`. All of these cases are expected behavior for JSON outputs, the structured outputs feature that a request turns on with `output_config.format`.